**The `pdf` Skill**

`pdf` is the identifier of Anthropic's pre-built PDF Agent Skill in the Claude API, and its job is to generate PDF documents. Pre-built Agent Skills are provided by Anthropic and extend Claude with specialized expertise for work such as document creation. Listing the Anthropic-managed Skills through the Skills API shows `pdf` together with the three Office Skills, `pptx`, `xlsx` and `docx`.